**Q: I honestly can't tell whether my Zoom integration is broken because of something I wrote or because of something on Zoom's end. How do I find out?**

The last two steps of the troubleshooting checklist in the partner-built Zoom plugin (anthropics/knowledge-work-plugins) address this. First, test the failing Zoom REST API call with Postman, which the checklist recommends as the way to isolate whether the problem is in your code or in the API. Second, visit status.zoom.us to check Zoom's status. The plugin's common-errors reference also points to that page for a `503 Service Unavailable` response, which it describes as the Zoom service being down, and advises retrying later. Both checks come after five earlier ones: the HTTP status code, the error message, the Zoom error code, authentication and rate limits.